**Q:** One of our services sends `server-side-fallback-2026-06-01`, and newer examples use a July date. Is ours invalid now? Could we just drop it?

**A:** Yours is still accepted, but you can't drop the header. Server-side fallback, which lets the Claude Messages API retry a refused request on another model, is in beta and requires one of two beta headers: `server-side-fallback-2026-07-01` or `server-side-fallback-2026-06-01`. Send it with each request, including later turns of a conversation. In the Python SDK, it goes in `betas`:

```python
client = anthropic.Anthropic()

response = client.beta.messages.create(
    model="claude-opus-5-6",
    max_tokens=1024,
    fallbacks="default",
    messages=[
        {"role": "user", "content": "How do I prevent buffer overflows in C?"}
    ],
    betas=["server-side-fallback-2026-07-01"],
)
print(response.model)
```

Here `fallbacks="default"` retries on the model that Anthropic recommends for the refusal's category.